**Legacy ZDR and Covered Models: authorization, eligibility, exemption**

Legacy ZDR (legacy zero data retention) doesn't open Covered Models, the models that otherwise require 30-day retention, automatically. Claude Fable 5, 5.1 and 5.2 and Claude Mythos 5, 5.1 and 5.2 are unavailable under it unless Anthropic expressly authorizes them. Claude Opus 5.6 depends on the organization's eligibility. An organization that already has Legacy ZDR can also apply for a data retention exemption, which allows internal use of supported Covered Models and spans the Claude API, Claude Platform on AWS, and Claude Models on Google Cloud (Anthropic managed).